A Claude Code session set to Claude Opus 5 can't run and score the reviews in a code review eval, so switch to a different model, for example Claude Opus 5.5. Git Bash is a further need for these evals on native Windows. The repository matters too: it has to be a full Git clone, with bug fixes or reverts somewhere in its history. These are requirements of `/eval-builder`, the public beta command that tests `/code-review` against past bugs.